Claude Fable 5.2 and Claude Mythos 5 differ in price and in knowledge cutoff. Fable 5.2 is priced at $8 / $40 per million tokens (input / output) with a June 2026 reliable knowledge cutoff, while Mythos 5 is priced at $10 / $50 with a January 2026 cutoff. They share a 1M-token context, 128K max output, always-on adaptive thinking and a default effort of `high` on the Claude API.